A `tool_result` block is how a developer's code returns a tool's output to Claude in the Claude API. The code runs the requested tool, then builds this block with a `tool_use_id` equal to the `id` of the `tool_use` block that asked for the call. In this Python SDK example, `block` is that `tool_use` block and `result` is what the tool returned:

```python
import json

tool_result = {
    "type": "tool_result",
    "tool_use_id": block.id,
    "content": json.dumps(result),
}
```